Data Agent Kit Starter Pack is a plugin listed in the Claude marketplace on claude.com. It provides a specialized suite of skills, and its intended users are data engineers and database practitioners who work on Google Cloud. The listing describes those skills as covering data pipeline architecture, data transformation with dbt, Spark and BigQuery SQL notebooks, and workflow orchestration across Google Cloud's data services.